**Checking a record that Claude Tag fetched**

A record that Claude Tag retrieves from a connected tool can be verified by opening the same item in that tool and comparing the two. Ask three questions:

- Is Claude's version current?
- Is anything missing that you can see in the original?
- Did Claude say where each figure came from?

If something is off, say so in the thread, and Claude corrects itself.